An older travel-itinerary app trims and rewrites past turns before each call to Claude Fable 5.1 on the Claude API, while still returning thinking blocks. A rewrite of the history code is months away, and the team doesn't send the beta setting `prefix_mismatch_behavior`. Its only safeguard is an error handler.

That handler covers half the problem. Rewritten turns fail the prefix check, which compares `system`, `tools`, and earlier messages with what preceded a thinking block when Claude produced it. Code that isn't append-only (adding to history only at the end) and leaves the setting unset must handle both behaviors. It has to catch the 400 error, and it has to watch for failing thinking that reached Claude with no error. On Claude Fable 5.1 either can happen, and in the silent case the team is billed for blocks that reason about content that has since changed.